**`group_by[]` dimensions in Get Cost By Dimension**

`group_by[]` chooses the dimensions by which the Claude API's beta endpoint `GET /v1/organizations/analytics/cost` breaks out cost. It accepts at most 5 dimensions, and `cost_type` and `token_type` are not counted toward that number. Available values include `actor`, `actor_type`, `agent_id`, `api_key_id`, `claude_project_id`, `claude_tag_category`, `claude_tag_user_id`, `context_window`, `cost_type`, `deployment_id`, `environment_id`, `inference_geo`, `model`, `organization_id`, `product`, `rbac_group_id`, `service_tier`, `session_id`, `slack_channel_id`, `speed` and `token_type`.

```
GET /v1/organizations/analytics/cost?starting_at=2026-03-01T00:00:00Z&group_by[]=model&group_by[]=product
```